Kenji runs the build pipelines for a logistics startup and asks what he must install beforehand to get automated security checks on pull requests.

For the Claude Code Security Reviewer GitHub Action (anthropics/claude-code-security-review), he need not install its dependencies himself, because the action handles them all automatically. He follows the README's Quick Start and adds this to `.github/workflows/security.yml`:

```yaml
name: Security Review

permissions:
  pull-requests: write  # Needed for leaving PR comments
  contents: read

on:
  pull_request:

jobs:
  security:
    runs-on: ubuntu-latest
    steps:
      - uses: actions/checkout@v4
        with:
          ref: ${{ github.event.pull_request.head.sha || github.sha }}
          fetch-depth: 2
      
      - uses: anthropics/claude-code-security-review@main
        with:
          comment-pr: true
          claude-api-key: ${{ secrets.CLAUDE_API_KEY }}
```

The API key must be enabled for both the Claude API and Claude Code. The action is not hardened against prompt injection and should only review trusted PRs. The README also recommends the Claude Security plugin's GitHub Action instead of this action.